# Git MCP Server or GitHub MCP Server: Which One Fits?

Both servers plug into a Claude Agent SDK agent through the Model Context Protocol (MCP), but they serve different jobs. The deciding question is whether the work concerns a repository on your machine or the GitHub platform.

| | Git MCP server | Official GitHub MCP server |
|---|---|---|
| Scope | Local Git operations on a repository | Full GitHub platform integration |
| Tools | 13 Git-specific tools | Over 100 tools |
| Typical work | Commit history, file changes, branches, commits | Issues, pull requests, CI/CD monitoring, code security alerts |

**Pick the Git server** when the agent should summarize recent commits, inspect what changed, start a branch or record a commit in a local checkout.

**Pick the GitHub server** when the task lives on GitHub itself, particularly a workflow that would otherwise take several manual steps. It handles private repositories as well as public ones.

The GitHub option comes with two prerequisites in the Claude Cookbook observability agent example.

1. **A GitHub Personal Access Token.** Store it in the `.env` file as `GITHUB_TOKEN="<token>"`. The simplest way to get the demo working is a "Fine-grained" token left at its default options, meaning public repos and no account permissions.
2. **Docker, running on your machine.** The GitHub MCP server runs in a container for security and isolation. Install Docker Desktop, confirm the installation with `docker --version`, and if Docker refuses to start, check that virtualization is enabled in the BIOS.

A request such as "what happened in this repository lately?" needs only the Git server. A request to check on CI workflow runs or to go through open pull requests calls for the GitHub server.